**An incident in sequence, as Anthropic recommends running it**

Exploits can appear within hours of a patch, and response processes that take days are too slow. That is the premise of recommendation seven, shortening incident response time, in Anthropic's "Preparing your security program for AI-accelerated offense." Arranged in time order, the advice looks like this.

**Before anything happens.** The organization has already decided who can authorize emergency actions and how fast. This covers production patches, where Anthropic calls a two-week change-approval cycle a security risk in itself, and containment steps such as blocking a network path, rotating a credential or taking a service offline.

**An alert arrives.** A model investigates it before any human sees it. This "triage agent" works with read-only access to the Security Information and Event Management (SIEM) platform and a well-scoped set of query tools, and it can steer attention to the alerts most in need of human judgement.

**The incident is active.** A model serves as scribe and parallel investigator. It writes contemporaneous notes, captures and timestamps artifacts, and pursues investigation tracks the responder has not yet reached.

**Decisions come due.** Containment calls, disclosure calls and customer-comms calls belong to humans. Anthropic's rule is that their decision speed should never be held back by evidence collection, write-ups or similar tasks better given to an AI.

**The incident closes.** The model drafts the postmortem from the transcript. Drafting the root-cause analysis is also model work. Anthropic rates the scribe and investigator role as the least glamorous use of frontier models in security, but probably the one with the highest impact.